**Where a `chan_` ID sits in a URL**

A `chan_` ID belongs to a claude.ai project in the new projects experience, meaning one ongoing conversation in which Claude coordinates related work. It is found in the project's claude.ai URL, starting after `/project/` and ending before any question mark. Copying it takes nothing more than being able to open the project. Claude Enterprise project tag requests in the beta Admin API accept it wherever a `claude_proj_` ID would go.